**Q: The "Delete this organization" button in Claude Console won't respond when I click it. Bug?**

That's by design. When a Console Admin deletes a Claude Console organization, the final button becomes clickable only after the confirmation phrase has been typed. Enter "delete [your org name]" as indicated in the modal, using your organization's name. For an organization named Acme Labs, for example, the phrase would be:

```
delete Acme Labs
```

Follow the wording that the modal shows you. Once the button is clickable, click "Delete this organization" to confirm. Be certain before you do: the deletion affects all members of the organization, and it can't be reversed after seven days.